**Design note: choosing the Primary Owner account for a Claude Team or Enterprise organization**

*Context.* What a member can see and do in a Claude Team or Enterprise account follows from their role. Of the four built-in roles (User, Admin, Owner and Primary Owner), the Primary Owner is the one with a fixed headcount: each organization can have only one.

*What depends on this account.* Certain actions are exclusive to it. Only the Primary Owner can request a data export, and only the Primary Owner can request a Primary Ownership transfer. An Owner cannot start either request, and neither can an Admin or a User.

*Option A: a named person.* One individual holds the role. If the organization later wants someone else in it, the transfer request has to come from the Primary Owner account, since no other role can make it.

*Option B: a service account.* The Primary Owner is allowed to be a service account, meaning an account that isn't tied to an individual user. The exclusive permissions then sit with that account, and exports and ownership transfers are requested from it.

*Cost.* The Primary Owner seat uses one of the plan's licenses. That holds under either option, so an organization that picks a service account should count a license for it in addition to the licenses for the people who use Claude.